Removing stored secrets from a team's GitHub Actions deploys to the Claude API means declaring a place to work, an identity, a membership, a trusted token source and a rule. In the Anthropic Terraform provider these are `anthropic_workspace`, `anthropic_service_account`, `anthropic_workspace_service_account` (taking `workspace_id`, `service_account_id` and `workspace_role = "workspace_developer"`), `anthropic_federation_issuer` and `anthropic_federation_rule`. The token source is GitHub's OIDC issuer, whose signing keys come from OIDC discovery:

```hcl
resource "anthropic_federation_issuer" "github" {
  name       = "github-actions"
  issuer_url = "https://token.actions.githubusercontent.com"
}
```